A warehouse inventory bot lets Claude reason, explain its plan and then call a stock-lookup function. One afternoon the connection drops in the middle of the function's arguments, and the developer considers patching up the half-received JSON.

That fragment can't be salvaged. A message streamed from the Claude Messages API can contain multiple content blocks, of types such as `text`, `tool_use` (a tool call) and `thinking` (Claude's reasoning). Tool use and thinking blocks cannot be partially recovered after an interruption. Streaming can be resumed from the most recent text block.

The bot's recovery code therefore drops the incomplete `tool_use` block and continues from the last text it received. On Claude 4.6 and later models, that text goes in a user message with an instruction to continue. If the stream uses strict tools or structured outputs, the bot discards the partial output and sends the request again.